Amal asked a colleague to pull a full copy of their organization's Claude data before going on leave. He now wants to know how far the job got and whether anyone fetched the file, without interrupting her holiday.

The Claude Compliance API tracks organization data exports in three steps. `org_data_export_started` marks the beginning, `org_data_export_completed` marks the finish, and `org_data_export_accessed` records that the export file was accessed or downloaded via a signed URL.

```http
GET /v1/compliance/activities?activity_types[]=org_data_export_accessed
```

Putting all three names in the `activity_types[]` array gives him the whole sequence. A similarly named type, `org_data_residency_updated`, is unrelated to exports: it records an update to the organization's inference data residency settings.